**Who can read whose reasoning: thinking-block compatibility in the Claude Fable family**

On Claude Fable models thinking is always on, and the reasoning is carried in thinking blocks. Claude Fable 5.1 changed how those blocks may be reused. Relative to Claude Fable 5 and Claude Mythos 5 it made three breaking API changes, two of them about these blocks. The blocks became tied to the model that wrote them, and edits to earlier turns began to invalidate them, a rule known as preserved thinking. The third change made forced tool use (`tool_choice` of `any` or `tool`) return a 400.

Model binding is best learned as a list of readers for each writer.

*Written by Claude Fable 5.1.* Besides that model, three others can read the blocks: Claude Mythos 5.1, Claude Fable 5.2 and Claude Mythos 5.2. Every other model drops them. A conversation handed from Claude Fable 5.1 to Claude Fable 5 or to an Opus model therefore proceeds without that reasoning.

*Written by Claude Fable 5.2.* No earlier-released model can read them. Claude Fable 5.1 is the case people tend to miss, because the two models share so much API surface.

*Read by Claude Fable 5.2.* It accepts blocks from earlier models on the Claude API and, where offered, on Google Cloud Vertex AI.

Compatibility between these two Fable releases thus runs one way. Escalating a hard task from Claude Fable 5.1 to Claude Fable 5.2 keeps the reasoning on those platforms, while falling back loses it.

For preserved thinking on Claude Fable 5.1, opt-in controls are in beta. They are available on the Claude API, Claude Platform on AWS, Bedrock and Vertex, with availability on Foundry unconfirmed.